**A restart loop after restricting the health port**

Minutes after Ingrid limited her service's status port to local connections, Kubernetes began restarting the container over and over. She had added `--health-host 127.0.0.1` to the orchestrator for Claude Code self-hosted environments (public beta on Team and Enterprise plans), which serves `/healthz` and `/metrics` on loopback only. Her `httpGet` liveness probe could no longer connect, and Kubernetes restarts a container whose liveness probe fails.

With that flag, `httpGet` and `tcpSocket` probes of the health port must be replaced by `exec` probes that request `127.0.0.1` from inside the orchestrator's container:

```yaml
livenessProbe:
  exec:
    command: ["curl", "-fsS", "--noproxy", "*", "127.0.0.1:8080/healthz"]
```

Port `8080` is the `--health-port` default. The image must include `curl`, and `--noproxy "*"` should stay so that `curl` ignores proxy variables such as `http_proxy`.